Each morning, someone who builds a board-game rulebook translator dumps her login details as JSON, finds the token by eye and pastes it into two test scripts: one uses curl, the other is a child process that reads environment variables.

The copying is unnecessary. In the `ant` CLI for the Claude API, `ant auth print-credentials` exists to hand the active credential to a subprocess or raw-HTTP script, and a flag selects the output:

| Flag | What is printed |
|---|---|
| `--access-token` | the bare access token, for curl's `Authorization` header |
| `--env` | .env-format lines: `ANTHROPIC_AUTH_TOKEN`, plus `ANTHROPIC_BASE_URL` if the profile has one |
| none | the entire credentials JSON |

Her curl script wants the first form and her child process the second, whose lines are bare `KEY=value` with no `export`. The flagless JSON never belongs in a header, where it causes an empty response or HTTP/2 protocol error.